**Building the address from a region setting**

Dario maintains a cleanup script for a media company's research agents. He knows the path he needs to call when a session is finished, but he has hard-coded a guess for the hostname and wants the real one before a teammate in another AWS region reuses the script.

Archive Session for Managed Agents on Amazon Bedrock (beta) is sent to a regional host, `https://bedrock.$AWS_REGION.amazonaws.com`. The AWS region is part of the hostname, and the `/anthropic/v1/...` path follows it. The complete address is:

```bash
https://bedrock.$AWS_REGION.amazonaws.com/anthropic/v1/sessions/$SESSION_ID/archive
```

Dario replaces his guess with this template and reads `AWS_REGION` and `SESSION_ID` from environment variables. With `us-east-1` as the region, the host becomes `bedrock.us-east-1.amazonaws.com`. He sends the request to that URL as a `POST`.